Hannah built an agenda widget for her nonprofit's board calls. It reacts when a meeting starts or ends, and she wants it to stop reacting once a board member closes the agenda view. Her handler was written inline, so she has nothing to refer to when it is time to detach it.

The Zoom Apps SDK removes listeners with `zoomSdk.removeEventListener`. The pattern shown in the zoom-apps-sdk skill of the partner-built Zoom plugin keeps the handler function in a variable and passes that same handler, with the same event name, to both the add call and the remove call.

```javascript
const handler = (event) => { ... };
zoomSdk.addEventListener('onMeeting', handler);

// Later, remove it
zoomSdk.removeEventListener('onMeeting', handler);
```

Here `onMeeting` is the event for meeting lifecycle changes. Hannah moves her inline function into `handler` and makes the removal call when the view closes.